**`thread=False` and `thread: false`**

`thread=False` in Python and `thread: false` in TypeScript switch off the message thread that the beta tool runner otherwise uses by default, in SDK releases with the thread helper and on platforms that support threads. The value is given at the moment the runner is created. Message threads are a beta Claude Messages API feature that stores a conversation on the server for a short time.

```python
tool_runner(..., thread=False)
```

```typescript
toolRunner({ ..., thread: false })
```